**Finding out which Amazon Bedrock guardrail filter fired**

When a request passes through a Bedrock upstream of the Claude apps gateway and trips an Amazon Bedrock guardrail, the gateway can log which filter was responsible. That log does not include the matched text. Version 2.1.314 of Claude Code added this capability to the gateway's Bedrock upstreams, under the name `guardrail_trace`.